The sandboxed container behind the Claude API's code execution tool is the secure environment where every Bash command and file operation runs. It has no internet access. As a result, Claude can't download packages at runtime, and the code it writes is limited to the pre-installed libraries. Developers planning a data analysis or visualization feature should design it around that fixed set of libraries.